The Spend Limits API handles one half of what a Claude Enterprise incident responder may need: a higher spend cap. Broader access is a distinct change made elsewhere. For that, the organization provisions an incident-responders group ahead of time, with a custom role that grants the access, and adds the member to the group for as long as the incident lasts. The group step is conditional and applies only if responders need that access. When both changes are made, both are rolled back after the incident closes.